The **Voice shortcut** dropdown in Claude Desktop on Mac controls the key that triggers voice dictation in quick entry, the feature for reaching Claude from any app. It has three possible states: Caps Lock, a custom keyboard shortcut, or disabled entirely. Switching among them is how a user resolves a conflict with another application's shortcuts. The dropdown sits in **Settings > Desktop app** (**Settings > System**, under **This computer**, in the older Settings layout), and dictation itself requires macOS 14 or later.